# Briefing for plugin, mod and MCP server authors: Claude Code 2.1.327

Extensions to Claude Code can influence permissions and tool calls. Version 2.1.327 (November 17, 2026) adjusted how far that influence reaches in four places.

**Evaluations.** A plugin can ship a permission hook, which answers permission questions for tool calls. The release changed `claude plugin eval` so that its own deny rules hold over that hook. It also began flagging calls that the hook let through, so authors can see them in the evaluation.

**Artifacts.** Some organizations require approval of each new artifact. There, an artifact that only a plugin created or allowed can be refused, so a plugin's consent alone is not a guarantee. In the same organizations, a session with nobody to ask was changed to refuse a new artifact immediately, without a permission prompt. The Artifact tool also started refusing calls as soon as settings turn Artifacts off, even in a session that was already running.

**Code Mode.** An installed mod that hooks tool calls used to stop Code Mode, in which Claude works through scripts, from starting. That refusal was dropped. Whether Code Mode is available can still be decided above the author, since an administrator can keep it off in managed settings.

**Logs.** Authors who debug elicitation, where an MCP server requests input, will find less in the MCP server logs. For elicitation requests and hook answers, the logs were changed to keep three things: mode, action and field names. The full contents are no longer written there.